Code execution is a server-side tool on the Claude API, which means it runs on Anthropic infrastructure. It provides an Anthropic-hosted container with built-in file and bash sub-tools. The tool fits cases where Claude needs to run code in a sandbox that the developer does not want to manage. No client-side execution is involved, so the developer's application does not run the code that Claude writes.